Three files have to be in place before the title page and Sections 1-6 of a trial protocol are drafted. Metadata about the intervention lives in `waypoints/intervention_metadata.json`, the clinical research summary lives in `waypoints/01_clinical_research_summary.json`, and the `assets/` directory must hold one or more protocol templates saved as `.md` files. These are the stated prerequisites of Step 2, Clinical Protocol Foundation, in the clinical-trial-protocol skill for Claude Code, which Anthropic publishes in the anthropics/healthcare GitHub repository.